**Q: Which files hold the OAuth logic and the HTTP routes in the Linear quickstart?**

They are two separate files in the Linear × Claude Managed Agents quickstart, found in `managed-agents/linear` of anthropics/claude-quickstarts. `src/oauth.ts` implements Linear OAuth, using `actor=app` and a single-use `state`, and it also contains the token store. `src/main.ts` holds the Bun server and its routes. The bridge exposes `/oauth/authorize` for installing it into a Linear workspace, `/linear-webhook` for incoming Linear mentions, and `/managed-agents/webhook` for the `session.status_idled` event that triggers the reply. Note that `/oauth/authorize` has no login in front of it.